**Channel only** is a channel setting in Claude Tag that affects artifacts, the web pages a session publishes on claude.ai and links in the Slack thread. While a Slack guest is in a channel set to **Channel only**, Claude doesn't publish artifacts there. The rule depends on both conditions: the channel has this setting, and a guest is currently in it.